**New to this, sorry: can I store a document with Anthropic once and just point to it whenever I need cited answers from Claude?**

Yes. Upload it once through the Files API, keep the `id` that the upload returns, and reference that value as `file_id` in each citation request. In the `document` block, set the source `type` to `"file"`. This Python block goes in the `content` of a user message, with the variable `file_id` holding the uploaded file's ID:

```python
{
    "type": "document",
    "source": {"type": "file", "file_id": file_id},
    "title": "Document Title",
    "citations": {"enabled": True},
}
```

The same shape works for plain text files and PDFs. A scanned PDF with no extractable text can't be cited, because Claude can't cite images.